**I exported `ANTHROPIC_PROFILE` and figured it would win over the `ANTHROPIC_API_KEY` still in my shell. The Anthropic Rust SDK seems to ignore the profile. Bug?**

No, this is how the Anthropic Rust SDK works. `ANTHROPIC_PROFILE` belongs to a fallback search that covers the named profile, then a workload identity, then the active profile. The builder's `build` method runs that search only when `ANTHROPIC_API_KEY` and `ANTHROPIC_AUTH_TOKEN` are both unset, so either variable alone keeps it from happening.

Unset both variables to have the profile used. If it is still passed over, check for a credential set on the builder, or an `authorization`, `api-key` or `x-api-key` header set with `default_header` or in `ANTHROPIC_CUSTOM_HEADERS`. Those skip the search too.